# Troubleshooting: Claude Code's startup line about the usage-report Project

An interactive Claude Code session that reports usage under a claude.ai Project prints a line like this at startup:

```text
This session names claude.ai Project 4b1d7e2a-9c3f-4e8a-b6d1-2f5a7c9e0b13 for usage reports (~/.claude/settings.json)
```

**The line includes `ignored the invalid`.** One source held a bad value, and Claude Code fell through to the next source. Correct the value that the line names.

**A good value in a lower settings file is passed over.** Only the highest-precedence settings file that sets `attributionProject` counts. If its value isn't a valid Project ID, Claude Code skips the remaining files and goes to the organization default from `attributionProjectPolicy`. Fix the higher file.

**The line begins with `No claude.ai Project for usage reports`.** The named value is neither a Project UUID nor a Project ID. Copy it again from the Project's address, taking what follows `/project/` and stopping at any question mark. When the line tells you to ask your administrator, they need to correct managed settings or the organization default.

**There is no line.** Either nothing names a Project or the session can't send one. Check your Claude Code version, then the sending requirements: a claude.ai account sign-in, the Anthropic API used directly, a session that isn't a cloud session, and `CLAUDE_CODE_ATTRIBUTION_HEADER` not set to `0`. Finally, confirm that some source holds a non-empty value.

**`/project` isn't available for setting one.** Besides those same requirements, the command needs v2.1.345 or later and feature-flag fetching. It is offered on Enterprise plans, subject to the organization's data and compliance setup.